**A workspace's Claude Tag settings, with or without the organization's defaults**

To learn what applies in a Slack workspace once the organization's Slack defaults are factored in, a caller passes `include_inherited=true`; a settings level that cannot be read then causes a 503 rather than a resolved answer. Leaving the option off shows only the workspace's own stored values, with null marking inherited ones. Each response also has `sources`, which identifies the level every value came from. The beta Claude Tag API operation is Get Slack Workspace:

```
GET /v1/organizations/claude_tag/slack_workspaces/{id}
```